"We missed a binding deadline" is what the 🔴 Overdue classification signifies in Anthropic's claude-for-legal regulatory-legal plugin. That claim cannot be made safely when nobody has confirmed the rule is in force. Doubt arises when policy-diff, the skill that finds gaps, records `status_verified: false`, or when a rule older than 12 months or past its applicability date lacks a currency confirmation. Because such a deadline may not bind, the gap-surfacer skill bars Claude from marking these gaps Overdue.